**Hunting one out-of-print book across many shops**

A used-book finder looks up a title's editions, checks each edition at many sellers, then discards everything over the buyer's price. In the current loop, each lookup result returns to Claude's context, although the buyer needs only the three cheapest matches.

Programmatic tool calling on the Claude API suits chains like this, where the intermediate results don't matter. The tool calls run from code, the code does the filtering, and only the filtered result enters the context. Its documentation reports 24% fewer input tokens on agentic search benchmarks, together with a higher score.

That number is directional and is not a promise for this app, so the developer should measure cost per completed search on the project's own eval. The condition also matters: the feature is meant for chains whose intermediate outputs are not needed.